The `glob` tool of the `agent_toolset_20260401` toolset in Anthropic's beta Managed Agents API returns the paths that match a doublestar glob pattern, ordered newest first. The pattern is passed as a string in the `pattern` field, with `**/*.go` as an example. Absolute patterns are permitted only when the runner is configured to allow them.

```json
{
  "pattern": "**/*.go"
}
```